Exercising every branch of a sample expense policy takes receipts built for each case: a travel charge that always escalates regardless of amount, a deliberately ambiguous category, two amounts over the threshold, a couple in the manager-approval band, one missing the receipt image that the policy demands, and a handful that should auto-approve cleanly. That coverage is the design goal behind the twelve sample receipts of "Gate, expense approver", an example in the Claude Managed Agents cookbooks of Anthropic's claude-cookbooks repository.